**Troubleshooting: Claude API thinking blocks with no text**

*Symptom.* A Claude API response contains a `thinking` block, the content block that represents Claude's reasoning, but its thinking field is empty.

*Check the `display` setting first.* The `display` value inside the `thinking` request parameter controls what text comes back. Many models default to `"omitted"`, which returns each thinking block with a signature and no text. Setting `display` to `"summarized"` is the usual fix.

*If `display` is `"titles"`.* Thinking titles, which are in beta, show what Claude is working on. They are delivered only to streaming requests, so a non-streaming call gets none. Even in a stream, not every thinking block receives a title.

*If `display` is already `"summarized"`.* Claude Opus 5.6 and Claude Sonnet 5.6 can still return an empty block under this setting. Look at the stop reason to learn whether a refusal or the output limit cut the reasoning off. A response that ends normally can also contain an empty block on these two models, so an empty block doesn't always point to an interruption.

*If the gaps appear between tool calls.* Some Claude models write progress updates, which are notes between one tool call and the next. These notes come back as thinking blocks, and those blocks are empty by default. The agent looks as if it has gone quiet. Showing progress updates resolves this.

*What to do with the empty block.* Keep it. A thinking block with no text is valid as long as it has a signature, and it goes back to the Claude API in the conversation like any other block.